An event-planning assistant built on Claude Managed Agents works with an organizer through one long session. Halfway through, the organizer connects a ticketing system that is exposed as an MCP server. The developer's workaround is to end the session, start another with the extra server, and paste in a summary of the earlier work.

Since May 19, 2026, Claude Managed Agents has let you update the agent's MCP server and tool configurations associated with an active session. The update covers both kinds of configuration: the MCP servers and the tools.

For the event assistant, the backend can update the MCP server configuration on the session that is already active when the organizer connects ticketing. The same capability applies when the assistant's tool configuration needs to change as the planning work moves into a new stage.